The social-content-engine skill in Anthropic's small-business plugin notes that product grids and carousels have one image slot per product. Before generating, Claude is to enumerate the slots individually and map each to a specific product. The skill's example shows two slots with a confirmed `asset_id` (the ID returned by uploading the image to Canva) and one flagged for the owner:

```
Slot Product1_Image → "18k BTU Mini-Split"  → asset_id confirmed
Slot Product2_Image → "Smart Thermostat"    → asset_id confirmed
Slot Product3_Image → —                     → MISSING, ask the owner
```